**I ran `/terminal-setup` in VS Code and got "already configured". Did Claude Code overwrite my binding?**

It didn't. Claude Code's `/terminal-setup` command leaves existing bindings in place, and this kind of message means no change was made:

```
VSCode terminal Shift+Enter key binding already configured
```

On a first run, when the command writes the Shift+Enter keybinding into the terminal's configuration file, you see a confirmation along these lines instead:

```
Installed VSCode terminal Shift+Enter key binding
```

The wording tells you which case occurred: "Installed" confirms that a binding was added, while "already configured" reports that the one you had was left alone.